A structural engineer has been working through a difficult problem with Opus in Claude's text chat and hesitates to continue aloud on the walk home, assuming spoken conversations only handle quick questions. Claude's voice mode can use the same Claude models as text chat, so harder questions are within its reach. When it is turned on, voice mode starts with the model last used in text chat, for example Sonnet, Opus or Haiku, and automatically switches to the latest generation of that model. The engineer would therefore continue with the latest generation of Opus. Two limits apply. The models on offer in voice mode follow the person's plan, and Claude Fable is not currently available in voice mode, so an engineer who wants Fable cannot get it there.